Telling a user that an integration works when it has only been declared in `.mcp.json` would mislead them, so a checkmark has to rest on a real response. That rule comes from the cold-start-interview skill in Anthropic's ai-governance-legal plugin. Under it, Claude is to mark a connector ✓ only when a simple MCP tool call, like a search or a list, succeeds. An untestable connector gets ⚪ and the label "configured but not verified" plus a brief how-to. A missing one gets ✗, the manual alternative, and connection instructions. The skill calls the merely listed connector available and the responding one connected.